A chief financial officer at a multinational wants to know whether companies of her size expect AI agents to lower spending, or only to move faster. In the 2026 State of AI Agents Report on claude.com, enterprises stood out on cost. Over the next 12 months, 40% of enterprises expected cost savings or reduced operating expenses, compared with 31% of startups and small and medium businesses (SMBs) and 27% of mid-market companies.

Enterprises also led on quality: 43% expected higher quality or accuracy of outputs, versus 33% of startups and SMBs and 34% of mid-market companies. The report says cost savings come from reducing manual effort and avoiding expensive errors, and that enterprises are particularly positioned to capture them at scale.